`TUNNEL_ID` (`tnl_...`) is exported for a token rotation only if you set it during install, and `ANTHROPIC_WORKSPACE_ID` (`wrkspc_...`) is exported if your Workload Identity Federation rule is workspace-scoped. Both conditions concern re-running the setup component in a Docker Compose deployment of Claude Platform MCP tunnels (research preview) with programmatic access.

```bash
# export TUNNEL_ID=tnl_...   # set only if you set it during install
# export ANTHROPIC_WORKSPACE_ID=wrkspc_...   # if your rule is workspace-scoped
```